Orly Stern Izhaki, VP of Product, AI Works Platform at monday.com, said in an August 2026 claude.com article: "Adopting AI features is not the same as becoming an AI company." Izhaki's team set out to reimagine monday completely, from a work management tool into a place where people and agents get work done together. The mandate to transform the product came from the top, but each team and each employee had to translate it into concrete product choices and build their own agents.